The owner of a bike repair shop checks what he owes his suppliers and sees an overdue amount below zero. He knows that some bills are late, so the figure makes no sense to him.

Anthropic's cash-flow-snapshot skill, which belongs to the Small Business plugin, describes a cause that fits. According to the skill, the QuickBooks AP aging summary nets vendor credits into its buckets. AP means accounts payable, and an aging summary sorts unpaid bills into buckets by age. With credits subtracted inside those buckets, the summary can show a negative overdue figure.

When building a forecast, Claude is told to read `../../shared/quickbooks-report-traps.md` before quoting any total from a QuickBooks summary object, and to total the rows or use the detail call.